Prompts and Claude's outputs go unstored, yet a little technical data is kept, such as the cached JSON schema used by structured outputs or the brief fingerprint used by cache diagnostics. Claude API features that behave this way remain usable under legacy zero data retention (Legacy ZDR), because what they hold is minimal and documented. In the feature eligibility table their ZDR column reads "Yes (qualified)" rather than a plain "Yes".